**Guest mode in Zoom Apps**

Guest mode is the Zoom Apps feature that lets an app request authorization progressively from external guests in a meeting. As the Zoom plugin in Anthropic's `knowledge-work-plugins` repository describes it, external guests are either non-Zoom users or users who haven't installed the app. When a meeting includes such people, they enter the Zoom App in an unauthenticated state, and guest mode is how the app then moves toward asking them to authorize it.